**Someone planning the weekend rollback asks:** Our clients send the `self-hosted-files-2026-12-09` beta to self-hosted Claude Managed Agents 0.20.0. I believe an older server just ignores betas it doesn't know, so can the clients stay unchanged?

**Answer:** Don't rely on that. The old release can refuse that beta, and it also can't serve the Files API outputs produced on 0.20.0. Handle the Files API before the switch, while 0.20.0 is still running, in this order:

1. Stop giving agents work.
2. Let sessions finish.
3. Download the outputs that you need.
4. Have clients stop sending `self-hosted-files-2026-12-09`.

The beta comes off last, after the downloads are complete.